An operations lead allowed a vendor's whole family of subdomains so that Claude could read its APIs from Slack. She now wants to exclude just the upload host, and her workaround is to replace the wildcard with a long hand-written list of subdomains.

Claude Tag, which is Claude in Slack, has a direct answer: block the domain. A block stops requests that a channel's sandbox sends through Agent Proxy, the proxy at its network boundary, to a host the channel could otherwise reach. She can allow `*.example.com` and block `uploads.example.com` in the same bundle.

One exception matters if she later tries this on GitHub. In an Anthropic-hosted environment, GitHub API requests and git operations aren't affected by a block, because they go through a separate GitHub proxy. Sessions behind a self-hosted Agent Proxy have their own limits on blocking GitHub hosts.